A per-session `model` override in Claude Managed Agents (beta) replaces the agent's `model` object in full. The agent's own `effort` setting is therefore not carried over to that session. To run the session at a specific effort level, put `effort` inside the `model` object of the override, as in this value:

```json
{"id": "claude-opus-5-6", "effort": "high"}
```